You open `/sandbox` in Claude Code to turn Bash sandboxing off, and the **Mode** tab has no **No sandbox** entry. This can happen when your administrator enabled `allowManagedDomainsOnly` and you had turned sandboxing on in your user settings. Before fixing it, note that other projects depending on that same file will lose sandboxing too. The fix is to open `~/.claude/settings.json` and delete the `sandbox.enabled` key, which brings the option back.